**Research preview tunnel response in a Claude Enterprise compromise**

The research preview tunnel response is the procedure that comes first for certain compromised MCP tunnels in Claude Enterprise. It applies when the tunnel's page shows a **Beta** badge, shows a **Beta token**, or has no **Connect tokens** section. Any one of those signs means you start there, ahead of the standard compromise response. If the research preview steps are what sent you to the standard response, you don't repeat them.